The Etherscan connector for Claude lists 17 tools. Fifteen have names that begin with `get_`, and the other two are `render_etherscan_widget` and `resolve_ens_name`. The complete list on the marketplace page is:

```
get_block_by_timestamp
get_contract_abi
get_contract_creation
get_contract_source
get_gas_oracle
get_internal_transactions
get_logs
get_native_balance
get_supported_chains
get_token_transfers
get_transaction_by_hash
get_transaction_receipt
get_transaction_receipt_status
get_transaction_status
get_transactions
render_etherscan_widget
resolve_ens_name
```

Its listing states that every one of these tools is read-only.